**We'd like to script every credential in our Claude Tag bundles, including the OAuth sign-ins people set up in claude.ai. Is all of that possible over the API?**

Only part of it. The Claude Tag API (beta, Claude Enterprise plan) can create four credential types: `bearer`, `basic`, `gcp_service_account_key` and `oauth2_jwt_bearer`. You set the type in `auth.type` and put that type's fields beside it inside the `auth` object.

Other types, such as OAuth sign-ins, are read-only in the API. Your script can list them, but adding, changing and deleting them happens in claude.ai. Note that `oauth2_jwt_bearer` is not an OAuth sign-in. It holds a private key for the OAuth 2.0 JWT bearer flow.